The developer of a recipe-publishing site has a house style guide for ingredient lists and units. She has been pasting the whole guide into the system prompt of every agent she defines in Claude Managed Agents, and the copies have drifted apart.

A custom skill gives that guide one home. A skill is a set of agent instructions in the `SKILL.md` format, and on Claude Platform a new one is created through the Skills API with a `POST` to the collection path:

```
POST /v1/skills
```

The path carries no ID, because the request makes a skill that does not exist yet. Once the skill exists, its ID, which looks like `skill_abc123`, is what she puts in an agent definition's `skills` list. Later revisions of the style guide use a different endpoint, `POST /v1/skills/{id}/versions`, which adds a version to the existing skill.